A 3D-printing service has two engineers writing setup notes for the machine that will execute its slicing agent's commands. One writes "generate a key and schedule rotation." The other insists that no such key exists. Each may be right, depending on how the company reaches Claude.

In Claude Managed Agents (beta), a self-hosted sandbox relies on a worker, a program you run that carries out the agent's bash and file tool calls. On the Claude API, the worker authenticates with an environment key. You generate that key in the Claude Console, and storing and rotating it are your responsibilities.

On Claude Platform on AWS and Claude Models on Google Cloud (Anthropic managed), the worker has no environment key at all. It authenticates with the platform's credentials, so the key-generation step drops out of the setup notes.